Pooled group budgets are a Claude Enterprise feature that gives a group one shared monthly budget. With the budget shared, people who use Claude heavily are less likely to hit an individual limit early in the month while others leave budget unspent. Anthropic announced pooled group budgets as generally available in an article dated October 28, 2026.